**How an agent comes to hold a scope in Keycloak**

Roles connect agents to scopes when Keycloak serves as the authorization server for a self-hosted Claude Managed Agents deployment. A scope is a permission name that the MCP server defines, and three settings together decide which agents receive it.

The first is a clean starting point on the deployment's client. Every client scope except `basic` is removed when the client is created. The list has a second page, which holds two more to remove: `roles` and `web-origins`. In the client's dedicated scope, **Full scope allowed** is turned off.

The second is one realm role per MCP server scope. That role contains no other role, is not among the default roles, and belongs to no group. It is assigned on the **Scope** tab of the client scope that bears the scope's name. A client scope left without a role goes to every agent.

The third is one user per agent. Keycloak doesn't check the grant's `agent_id`, so each agent and each subagent has a separate user. The user joins no group and carries only the roles for that agent's scopes, although the `default-roles-` role that Keycloak adds by itself may remain. Users are added for all existing agents, and then for each new agent once the operator has set up their server. Before that point, the deployment can refuse to save an agent that names the MCP server.

A missing role does not make Keycloak refuse the request. An agent without the role still gets a token, and only the audience and scope checks on the MCP server stop it.